**Asking a client what has changed**

A change in job, health, family, home or education is the first thing an advisor asks about in the portion of a review devoted to the client's plans. Shifts in income needs, updates to the tax situation and updates to estate planning complete that portion. The `client-review` skill groups these subjects under the agenda item "Planning updates". The skill is in the meeting-prep-agent plugin of Anthropic's anthropics/financial-services GitHub repository.